Proposing an edit to an existing file in an html-plan page means pasting unified-diff lines for that one file, with each hunk left whole: dropping lines from a hunk's middle is never allowed, and a second file needs a second block. Line numbers in the gutter come from an `@@ -a,b +c,d @@` header or from `start="N"`. The word "sketch", which marks code that has not been written, is unnecessary here, since a diff is by nature a proposal. The markup is a `doc-code` block carrying `diff` and `file="path"`, as defined by html-plan in Anthropic's claude-plugins-community repository.

```html
<doc-code diff file="path" start="N">
```